**Reviewing a proxy for rewrites that break Claude's thinking blocks**

Two questions catch common faults when reviewing code that forwards Claude API requests containing replayed `thinking` blocks, which stay valid only while the earlier conversation is unchanged. First, does it relocate system messages? A `role: "system"` message belongs at the position the caller gave it; lifting it into top-level `system` makes all thinking in that conversation invalid. Second, how does it stop tool calls? Dropping the `tools` array is the wrong method. The safe one sends the tool definitions as before and adds `tool_choice: {"type": "none"}`.